The Python worker that writes product blurbs for a hardware store is moving to GKE with Workload Identity, and its developer wants to change how it signs in without touching the code that talks to Claude.

In the Anthropic Python SDK, Workload Identity Federation (WIF), the exchange of a Google identity token for a Claude API access token, is configured on the client through `WorkloadIdentityCredentials`:

```python
import os
import anthropic
import google.auth.transport.requests
import google.oauth2.id_token
from anthropic import WorkloadIdentityCredentials

AUDIENCE = "https://api.anthropic.com"

def fetch_google_identity_token() -> str:
    request = google.auth.transport.requests.Request()
    return google.oauth2.id_token.fetch_id_token(request, AUDIENCE)

client = anthropic.Anthropic(
    credentials=WorkloadIdentityCredentials(
        identity_token_provider=fetch_google_identity_token,
        federation_rule_id=os.environ["ANTHROPIC_FEDERATION_RULE_ID"],
        organization_id=os.environ["ANTHROPIC_ORGANIZATION_ID"],
        service_account_id=os.environ["ANTHROPIC_SERVICE_ACCOUNT_ID"],
        workspace_id=os.environ.get("ANTHROPIC_WORKSPACE_ID"),
    ),
)

message = client.messages.create(
    model="claude-opus-5-6",
    max_tokens=1024,
    messages=[{"role": "user", "content": "Describe a claw hammer"}],
)
```

The rule, organization and service account IDs come from `os.environ[...]`, while the workspace ID is read with `os.environ.get`. The `client.messages.create` call is written as usual.